**Which leaf schema has only required fields?**

In the beta transparency log for Access Transparency, served by the Claude Compliance API, each event is committed as a leaf whose first byte names its field set. One field set contains nothing optional. Nine of its 11 top-level keys are `id`, `type`, `created_at`, `accessed_at`, `organization_id`, `organization_uuid`, `workspace_id`, `accessor_department`, and `reason_code`. The other two carry nested keys: `actor` holds `type` and `email_address`, while `resource_details` holds `type`, `id`, and `parent`. That all-required schema is leaf version `0x01`.